Switching a control on or off, or replacing the key or bucket set for one region, does not require resending the rest of a user profile's settings for Claude on Google Cloud's Agent Platform, because any control or region omitted from the request remains unchanged. The change is posted to the same path that a GET request reads from:

```
POST /v1/user_profiles/{user_profile_id}/providers/google/data_controls
```

Within the beta User Profiles API of the Claude API, this operation is named Update Google-Managed Data Controls.